# Code review: hooks and MCP configuration in a Claude Code plugin

These review comments concern a Claude Code plugin with one `PostToolUse` hook and a bundled MCP server.

**Comment 1: quote the plugin root.** The hook's shell-form command reads:

```shell
${CLAUDE_PLUGIN_ROOT}/scripts/format.sh
```

On a machine where the plugin's path contains a space, the error shows the path cut off at that space. Wrap the variable in double quotes, or use exec form instead:

```shell
"${CLAUDE_PLUGIN_ROOT}"/scripts/format.sh
```

Running `claude plugin validate` on the plugin's directory raises a quoting warning for the unquoted variable.

**Comment 2: fix the event name.** The hook is registered under `posttooluse`. Event names are case-sensitive, so write `PostToolUse` exactly. Because this is a tool event, also confirm that the `matcher` matches the tool name.

**Comment 3: decide whether exit code 2 is intended.** A second script in the plugin exits with code 2 on any problem. In Claude Code, that code blocks the action the hook ran for, such as a tool call or a prompt. When the hook's stderr serves as the blocking message, the error closes with `This hook comes from the <plugin> plugin.`, so users can tell which plugin to disable or fix. Before v2.1.281 the plugin was not named. A blocking message that shows a path cut at a space calls for the fix in comment 1.

**Comment 4: the MCP error is ours.** Testing produced `Invalid MCP server config for "<server>"` with `headersHelper for MCP server '<server>' references ${user_config.*}`. This error, like `has an invalid MCP url`, points at the plugin's own configuration. We must correct the `headersHelper` or `url` in our MCP configuration; users who hit it are expected to report it to us.